Fast mode, requested with `speed: "fast"`, may not be available everywhere a project wants to run Claude Opus 5.6, and Claude Opus 5.6 returns an error when it is missing. A project migrating from Claude Opus 5.5 or Claude Opus 5 has two options in that case. It can use Claude Opus 5.5 for the request, or it can move the request to standard speed.